**Q: I have two IDs for the same workspace, a `wrkspc_` one and a plain UUID. Which goes in the AWS KMS key policy for Claude's CMEK?**

If that UUID is the workspace's compartment ID, use it. An AWS KMS key policy for customer-managed encryption keys (CMEK) can name workspaces, and it names them by compartment ID. That is a UUID Anthropic gives each workspace for encryption. The ID that starts with `wrkspc_` is the workspace ID, a different value, and it is not what the key policy uses. A quick check before saving the policy: if an entry for a workspace begins with `wrkspc_`, you have pasted the wrong identifier.